**Code review flagged my single `catch { showAlert() }` around `session.respond(to:)`. What should error handling look like when the model behind the session is Claude?**

With Claude for Foundation Models, the beta Swift package that plugs Claude into Apple's Foundation Models framework on the OS 27 betas, split the handler into three clauses:

```swift
do {
  let response = try await session.respond(to: prompt)
  print(response.content)
} catch ClaudeError.missingCredential {
  // Prompt for a Developer API key.
} catch let error as LanguageModelError {
  // Rate limits, timeouts, guardrails, .contextSizeExceeded, decoding.
} catch {
  // Other ClaudeError cases, other API errors, transport errors.
}
```

The first clause lets you ask for a key. The second collects errors that arrive in the framework's own shape. Keep your general `catch` as the third clause, because the other `ClaudeError` cases, the remaining API errors and transport failures all end up there.